**Running an npm package from a skill, on Node.js or on Bun**

Which runtime the user has decides how an Agent Skill should call an npm package such as eslint from its `SKILL.md` instructions. On a machine with Node.js, the runner is already present: `npx` fetches the package when needed, executes it and keeps it cached for later use. Adding `@version` after the package name makes the run reproducible. Only where Bun is installed instead of Node.js should the skill switch to Bun's equivalent, `bunx`, which takes the same command shape.

```bash
npx create-vite@6 my-app
bunx create-vite@6 my-app
```